A project created from the working folder carries settings forward in Claude Cowork's cloud cost anomaly workflow. The working folder is where the billing CSV, tag-to-team mapping and previous report are kept. Once you create a project from it, your cost thresholds and your known-okay exceptions persist from month to month.